A developer building a language-tutoring chat on Claude Managed Agents notices that the first part of the agent's activity sometimes never reaches the screen. Her code sends the student's opening message, then connects to listen for the agent's events. When the agent responds quickly, the beginning of the exchange is gone.

The cause is ordering. In Managed Agents, a session delivers the agent's events over a server-sent events (SSE) stream, which the TypeScript SDK opens with `client.beta.sessions.events.stream(session.id)`. If the kickoff event, such as the first `user.message`, goes out before that stream is open, the agent may process it and emit its first events while no consumer is attached. The client misses those events.

She should always open the stream first, send the kickoff event with `client.beta.sessions.events.send()` second, and then read from the stream she already holds.